After switching her theatre's script archive to a different vector database, Ingrid found that her code kept sending Claude the least relevant scenes. She was still picking the result with the highest number, but the new database's documentation labeled that number a distance.

Cosine distance, a term often seen in vector database documentation, runs in the reverse direction of cosine similarity:

```
cosine distance = 1 - cosine similarity
```

With cosine similarity, which compares two embeddings (numerical representations of text) by the angle between them, values close to 1 mean very similar. With cosine distance, values close to 0 mean high similarity and larger values mean less similarity. A similarity of 0.983 equals a distance of 0.017, while 0.398 equals 0.602. In Ingrid's retrieval-augmented generation (RAG) pipeline, the fix is to choose the chunks with the smallest cosine distance for Claude's prompt.